Which Claude models refuse a fixed token allowance for thinking? Opus 4.7 and later, Sonnet 5 and later, and Fable / Mythos 5/5.1/5.2 all do, and the Claude API reports the refusal as a 400. On these models the budget mechanism is removed and adaptive thinking, in which the model sizes its own thinking, takes its place. The Java code that triggers the error is `ThinkingConfigEnabled.builder().budgetTokens(N)`, and the configuration to send instead is `.thinking(ThinkingConfigAdaptive.builder().build())`.